Scheduling a review with four surgeons' assistants takes Colin, a clinic office coordinator, half an hour of flipping between calendars and old emails. He wants Claude to do the lookup, and his administrator asks which permissions are involved.

The Microsoft 365 connector for Claude, available on all plans, has four read-only Outlook tools for work or school accounts:

- `outlook_email_search` searches email with sender and date filters, using `Mail.Read` (`Mail.Read.Shared` for shared mailboxes).
- `outlook_calendar_search` searches calendar events, using `Calendars.Read` (`Calendars.Read.Shared` for shared calendars).
- `find_meeting_availability` finds available meeting times, using `Calendars.Read.Shared`.
- `outlook_find_available_time` finds open times for a meeting with other people, using `Calendars.Read.Shared`.

Tools that work with dates or times also use `MailboxSettings.Read`, when granted, for the user's time zone. These are the main permissions per tool; admin consent grants the connector's full permission list.